Promotion checklists at a hardware store chain tick a box when an associate finishes a Claude course. The first version ticks it for anyone who isn't marked as "just signed up" or "underway", and it credits a cashier who dropped out.

Claude Academy enrollments in the Admin API report progress in `status.type`. `enrolled` means the member hasn't started a lesson or taken a quiz on Claude Academy, `in_progress` means they have done one of those, `completed` means they finished, and `withdrawn` means they withdrew from the course. The cashier was `withdrawn`. Reasoning by elimination is also unsafe because Anthropic can add statuses, and code should treat an unrecognized one as not completed. A positive test in Python handles both problems:

```python
def course_done(enrollment):
    return enrollment["status"]["type"] == "completed"
```

With this check, a withdrawal or a future status leaves the box unticked.